`/bro` is one of the commands in the Unpaid Intern plugin on the Claude marketplace. It re-explains the last answer as if the user had got lost. The listing words the description in the user's own voice: "Re-explain the last answer like I got lost." The command's target is the most recent answer.